Resources, as a content type of Agent Skills on Claude Platform, are reference materials such as database schemas, API documentation, templates or examples. An Agent Skill is a directory that can also hold instructions and executable code, and each type has a different strength. For resources, that strength is factual lookup. A resource file loads into Claude's context window only when Claude reads it, so a bundled schema adds no tokens while it goes unread.